To create breakout rooms with the Zoom Windows Meeting SDK, the workflow example in the partner-built Zoom plugin for Claude sets the options first and then makes one call per room. Each room name is a C++ wide string, written with the `L` prefix, and the sample names are Team Alpha and Team Beta.

```cpp
ConfigureBreakoutRooms(creator);
creator->CreateBO(L"Team Alpha");
creator->CreateBO(L"Team Beta");
```

Here `creator` is an `IBOCreator*`, the pointer for the Creator role. These calls run, in this order, inside the handler `OnCreatorRoleReceived(IBOCreator* creator, IBOData* data)`.